A backend developer named Tomás already has a security-reviewer role saved for Claude Code. He wants one of several parallel Claude sessions to take on that role for the login code, and he has been retyping the role's instructions from memory each time.

Retyping is unnecessary. In Claude Code's agent teams, a lead session spawns teammates, which are separate Claude Code instances, and a teammate can be based on a saved subagent definition. Tomás names the definition in the same request that asks Claude for the teammate:

```text
Spawn a teammate using the security-reviewer agent type to audit the auth module.
```

Claude Code reads the named definition and applies parts of it, such as its `tools` list, to the teammate. The feature is experimental and stays off until `CLAUDE_CODE_EXPERIMENTAL_AGENT_TEAMS=1` is set in `settings.json` or the environment.